**The help-docs link in Claude's connector setup flow**

The help-docs link is shown inside Claude during the in-product flow for setting up a connector, which is an MCP server that links Claude to an app or service. It is not partner-customizable. A partner that lists its connector in the Connectors Directory, the catalog shared by the Claude products, can't change this link or point it at a page of its own choosing.